To pick a model for a university lab's equipment-booking assistant, a research engineer is writing a benchmark loop over recent Claude releases. Every run must call the lab's hosted instrument-calendar server, so each candidate has to work with that connection.

The connection is made by the MCP connector, a beta feature through which the Messages API talks to remote Model Context Protocol (MCP) servers. It supports thirteen Claude 5-series models as well as `claude-mythos-preview`, which gives her this Python list:

```python
candidates = [
    "claude-opus-5-6", "claude-opus-5-5", "claude-opus-5",
    "claude-sonnet-5-6", "claude-sonnet-5-5", "claude-sonnet-5",
    "claude-haiku-5-5",
    "claude-fable-5-2", "claude-fable-5-1", "claude-fable-5",
    "claude-mythos-5-2", "claude-mythos-5-1", "claude-mythos-5",
    "claude-mythos-preview",
]
```

Her loop passes each ID as `model` to `client.beta.messages.create`, sending the calendar's `mcp_servers` entry and its matching `mcp_toolset` in `tools` with every request.